Priya builds a logistics assistant in C# whose route calculation can take a long time. She has written her own background queue around that tool, and she wonders whether the Claude API has something built in before she invests more in it.

The feature to look at is async tools, meaning asynchronous tools, which the Anthropic C# SDK gained in version 13.19.0 on 2026-12-09. That release added three pieces: a `status` field on tool results, the `wait_20261101` tool, and `capabilities.async_tools`. Priya needs 13.19.0 or later to have them in the SDK.

The same release extended Claude Managed Agents. Sessions and deployments both gained `async_tools`, and custom tools gained `permission_policy`. If Priya also runs her assistant on Managed Agents, she finds `async_tools` on the session or the deployment, and `permission_policy` on the custom tool.